**Four chores a custom loop inherits**

Writing your own agentic loop for Claude's beta browser and computer toolsets (Python and TypeScript SDKs) means reproducing what the tool runner would otherwise handle:

1. Find the instance whose `toolset_name` (TypeScript: `toolsetName`) matches the call's `toolset_name`.
2. Keep one record of failures for browser calls and another for computer calls, turn by turn.
3. Reply to a skipped call with the wording that belongs to its toolset, since the browser and the computer each have their own.
4. Answer each call on the matching instance, through `tool_result` in Python or `toolResult` in TypeScript.